**From a bug in Slack to a draft pull request**

An engineer who wants a bug handled from Slack can hand it to Claude, which first reproduces the problem, then opens a PR as a draft, and then tracks CI to green. GitHub is the one tool that has to be linked to the channel by an admin. Adding Sentry or Datadog is a choice, not a requirement. Claude Tag, the Slack form of Claude, calls this use case "Fix bugs".